**The daily certificate CronJob for our MCP tunnel (Claude Enterprise, Helm) evidently didn't do its work. Can I trigger it now without waiting for the next scheduled run?**

Yes, provided that the setup component issues your server certificate. If the last setup run failed, run setup again first. Then create a one-off Job from the `mcp-tunnel-cert-renew` CronJob, wait for it to complete, read its log and delete it:

```bash
kubectl -n mcp-tunnel create job renew-now --from=cronjob/mcp-tunnel-cert-renew
kubectl -n mcp-tunnel wait --for=condition=complete job/renew-now --timeout=120s
kubectl -n mcp-tunnel logs job/renew-now
kubectl -n mcp-tunnel delete job renew-now
```

The wait gives up after 120 seconds. An install with another name uses that name in place of `mcp-tunnel`. If you issue the certificate yourself, skip these commands and renew it on your side.